**Q: My understanding is that a Zoom integration has to pick a side: call the Zoom APIs or use MCP, never both. Is that how the Zoom plugin for Claude frames it?**

No, it allows a third option. In the partner-built Zoom plugin in the GitHub repository anthropics/knowledge-work-plugins, the use-case index of the `zoom-general` skill includes a guide called "APIs vs MCP Routing" (`use-cases/apis-vs-mcp-routing.md`). It helps you choose among API-only, MCP-only, and hybrid routing, using official Zoom criteria. The skill describes the Zoom APIs as deterministic and MCP as AI-driven, and a hybrid design uses both. The related skills are `zoom-rest-api` and/or `zoom-mcp`, depending on the route you choose.